**`crossSessionInbound`**

`crossSessionInbound` is a Claude Code key with two restrictive values, `hold` and `refuse`. When either one appears in the project local file `.claude/settings.local.json`, Claude Code honors it over a value that lets more messages through, whether that looser value comes from managed settings, the `--settings` flag, or user settings. This is an exception to the normal order, in which an organization's managed settings and the command line rank above the local file.

```json
{
  "crossSessionInbound": "hold"
}
```